A property-management startup wants Claude to pull text from lease PDFs. The first draft of their instructions explains what the PDF format is, says that a library is needed, notes that many exist, and mentions installing one with pip before any code appears.

In an Agent Skill's instruction file, `SKILL.md`, a verbose passage like that runs to approximately 150 tokens. A concise version does the job in approximately 50 by naming the Python library and showing its use:

````markdown
## Extract PDF text

Use pdfplumber for text extraction:

```python
import pdfplumber

with pdfplumber.open("file.pdf") as pdf:
    text = pdf.pages[0].extract_text()
```
````

The short form assumes that Claude already has information about PDFs and about how libraries work. The startup should drop the background and keep the library choice and the snippet, because every token of a loaded `SKILL.md` competes with other context.